**How many approvers, teams and classifiers a policy can name**

Sixteen is the highest value for `seats` written as a number, and also for the `count` of a set such as `{ count: 1, from: [acme/security, "!pr/authors"] }`. One `seats` holds up to 8 sets, while `resolution` holds up to 16. Teams stop at 10, whether in one list or across all the sets of one `seats`, and a single `use` takes 8 names. A file may name 16 custom classifiers and ask for 32 different classifier runs. Exceed any of these and Claude Approvals refuses the policy file.